Two kinds of file play different roles in the skill documentation of the partner-built Zoom plugin for Claude. One is recommended as an operational convention but is not required for a skill; the plugin's RTMS 5-Minute Preflight Runbook (`skills/rtms/RUNBOOK.md`) places itself in that category. The other is the agent-skill standard entrypoint, and it doubles as a way to navigate larger skill docs. The runbook identifies that entrypoint file as `SKILL.md`.